**How do I create a scheduled task in Claude Cowork, and can I shut my laptop once it's set?**

There are two ways to create one: ask Claude to set up a scheduled task, or open Scheduled in the sidebar. Shutting the laptop is a problem if the task uses a folder on your computer. In that case the computer must stay on and awake with the Claude desktop app open, so that Claude can access the folder during the run. A task that appends entries to `decision-log.md` in a local Decisions folder every weekday at 5pm, for instance, needs the machine awake and the app open at that time.